# Worked example: measuring a cold-cache baseline on the Claude API

Speculative prompt caching warms the prompt cache while a user types. Judging its benefit takes a baseline, and the Claude Cookbook example (May 15, 2025) builds one with standard prompt caching. Nothing is sent during typing. After the user submits, a single request makes the Claude API both load the context into the cache and generate the answer.

The code uses the Anthropic Python SDK, with `client` an `AsyncAnthropic` instance and `MODEL` set to `claude-sonnet-5-5`. `full_message` contains the SQLite files `btree.h` and `btree.c`, marked for caching, followed by the question. `DEFAULT_CLIENT_ARGS` supplies the `system` prompt and `max_tokens`.

```python
start_time = time.time()
first_token_time = None
async with client.messages.stream(
    messages=[full_message],
    model=MODEL,
    **DEFAULT_CLIENT_ARGS,
) as stream:
    async for text in stream.text_stream:
        if first_token_time is None and text.strip():
            first_token_time = time.time() - start_time
            break
    response = await stream.get_final_message()
total_time = time.time() - start_time
```

Streaming makes time-to-first-token observable: the loop over `stream.text_stream` notes the elapsed time at the first non-blank text chunk. `get_final_message()` then returns the complete response, whose `usage` object carries four counts.

The run recorded in the Cookbook showed a time to first token of 20.87 seconds and a total response time of 28.32 seconds, with this usage:

| Field in `response.usage` | Value |
|---|---|
| `input_tokens` | 22 |
| `output_tokens` | 362 |
| `cache_read_input_tokens` | 0 |
| `cache_creation_input_tokens` | 151629 |

No tokens were read from the cache, and 151629 were written to it by the same request that answered the question. Speculative prompt caching moves that cache loading into an earlier background request.